A creation webhook for a memory store that you didn't make yourself is possible in Claude Managed Agents (beta): an Anthropic-operated process that clones one of your stores triggers the same event as your own creation, `memory_store.created`. Archiving a store is reported as `memory_store.archived`, but repeating the archive on that store sends no second event. Removing a store, archived or not, arrives as `memory_store.deleted`. Notifications stop at the store level, since neither individual memories nor memory versions emit webhooks.